**Q: Chronology rebuild in claude-for-legal's litigation-legal plugin: what does the diff show?**

Three kinds of change. When a matter's `chronology.md` already exists, the /chronology skill in the litigation-legal plugin (Anthropic's repository anthropics/claude-for-legal) tells Claude to compare the new build with the prior version and report these:

- New events are the ones added since the last build.
- Modified entries are existing events that have had new sources added to them.
- Removed entries are the ones that have dropped out of the chronology.

The skill describes removals as rare and tells Claude to note why an entry was removed.